**Q: I'm new to investing and I really like using Claude. Someone offered me a way to get a small piece of Anthropic. They say it's only indirect exposure, so it should be fine. Should I trust it?**

Start from the assumption that the offer is invalid. That is Anthropic's own guidance for anyone offered a way to participate in an investment in the company, and it applies even when the participation is described as indirect. Anthropic also says plainly that you would be investing at your own risk. Behind this advice are the transfer restrictions in its bylaws, which void any sale or transfer of Anthropic stock, or of an interest in it, that lacks Board of Directors approval. Speak with a qualified financial advisor or attorney before making any decision.